What do I put for the previous message id when there is no previous message? I'm turning on Claude's cache diagnostics in Java and this is the opening request.

Pass null, typed as a `String`. The first turn has no earlier response to point at, so the Anthropic Java SDK call looks like this:

```java
.diagnostics(DiagnosticsParam.builder()
    .previousMessageId((String) null)
    .build())
```

The `(String)` cast is required. A bare `null` leaves the `previousMessageId` call ambiguous, and the cast is what resolves it. Cache diagnostics are a non-beta feature, so this line goes on a request sent with `client.messages()`, built from the types in `com.anthropic.models.messages`. From the second turn on, the null gives way to the earlier response's id, `previous.id()`.